The only person who understands a utility's rate calculations can give the modernization a few hours a week, and the diffs are enormous. The project lead must make those hours count.

Anthropic's guide "How to prepare for AI-driven code modernization projects" gives two rules. First, design the output format with the reviewers: agree on what information and format make review fastest and which signals give more confidence than others, and have them review early sample outputs in Step 5, when the agentic workflow is built and refined.

Second, allocate subject matter expert (SME) time effectively. SMEs won't read every final diff, but their judgment is still the scarce input. They should be able to go straight to changes in the highest-risk tiers, and to the flagged agent decisions within each, without wading through large diffs. A small number of expert hours then covers the riskiest changes.